A compaction block that contains a secret, personal data that must be deleted, or injected text does not stay in a Claude conversation. Delete the block and start from a summary that you write yourself. The cleanup continues with the reasoning: remove every `thinking` and `redacted_thinking` block that follows the first place the text appeared, because each of them can repeat it and none can be read or edited. If the text was also in `system` or `tools`, remove all such blocks.